Amazon Bedrock's model list for classifier refusals sits almost entirely inside the list of Amazon Bedrock (bedrock-runtime). Classifier refusals are Messages API responses in which a safety check declined the request. Seven models appear on both platforms: Claude Fable 5.1, Claude Fable 5, Claude Mythos 5.1, Claude Opus 5.5, Claude Opus 5, Claude Sonnet 5.5 and Claude Haiku 5.5. The eighth entry on Amazon Bedrock, Claude Mythos 5, is its only model outside that overlap.